The governance amendment procedure in the Model Context Protocol (MCP) community sets stricter requirements than the ordinary review of a Specification Enhancement Proposal (SEP). A proposal that amends governance has to meet those stricter requirements as well, beyond SEP review and acceptance by the Core Maintainers. Under the SEP review and voting rules, Lead Maintainers keep their existing authority.